A high school chemistry teacher keeps lab grades in a spreadsheet and is tired of dragging the same calculation down every time a student joins. She tried a single formula meant to fill the whole column, and it isn't behaving as she expected.

What she attempted is a spilling formula, one whose results extend across several cells. The Google Sheets Skills - Automations.app plugin in the Claude marketplace includes a skill for these, named `google-sheets-array-formulas`. It is for designing and troubleshooting spilling formulas in Google Sheets using ARRAYFORMULA, FILTER, MAP or simple scalar formulas, meaning formulas that return a single value. Since the skill covers troubleshooting as well as design, it applies both to her broken attempt and to a fresh version of the grade column.